**How the Anthropic C# SDK is versioned**

The Anthropic C# SDK, the library that gives C# applications access to the Claude API, is distributed as the `Anthropic` package on NuGet. Its release numbers generally follow SemVer, the Semantic Versioning 2.0.0 conventions. The word "generally" matters, because the SDK departs from strict SemVer in a defined way: certain backward-incompatible changes, meaning changes that can break code written against an earlier release, may arrive in a minor version instead of waiting for a major one.

Two categories of breaking change are eligible for a minor release.

The first covers library internals. Some parts of the SDK are technically public, so application code is able to reach them, but they are neither intended nor documented for external use. These parts can change incompatibly in a minor version, and an application built on them can break after such an upgrade.

The second category is defined by reach rather than by location in the library. A change that isn't expected to impact the vast majority of users in practice may also be shipped as a minor version, even though it is backward-incompatible.

These exceptions sit inside a broader commitment. Backward compatibility in the C# SDK is taken seriously, with the aim that developers can rely on a smooth upgrade experience. A developer reading a minor version bump of `Anthropic` should therefore expect compatibility as the norm, and look for trouble in the two places named above: dependencies on undocumented internals, and changes whose practical effect is expected to miss most users.